**Q: Which models can I pick for a Claude Managed Agents agent?**

Claude Managed Agents (beta) supports twenty models. An agent's definition includes its model, and these are the supported IDs, grouped by family:

- Fable: `claude-fable-5-2`, `claude-fable-5-1`, `claude-fable-5`
- Mythos: `claude-mythos-5-2`, `claude-mythos-5-1`, `claude-mythos-5`, `claude-mythos-preview`
- Opus: `claude-opus-5-6`, `claude-opus-5-5`, `claude-opus-5`, `claude-opus-4-8`, `claude-opus-4-7`, `claude-opus-4-6`, `claude-opus-4-5-20251101`
- Sonnet: `claude-sonnet-5-6`, `claude-sonnet-5-5`, `claude-sonnet-5`, `claude-sonnet-4-6`
- Haiku: `claude-haiku-5-5`, `claude-haiku-4-5-20251001`

Two of the IDs carry a date suffix, `claude-opus-4-5-20251101` and `claude-haiku-4-5-20251001`. The remaining eighteen are listed without one, so copy each identifier exactly as written here.